An online furniture shop has a support agent that reads help center articles. While reviewing its setup, the developer realizes that nothing he wrote stops the agent's sandbox from contacting any host on the internet.

On Claude Managed Agents (beta), a cloud environment has a network setting for this. The recommended value of the environment's `networking.type` is `limited`, with only the hosts that the agent needs listed in `allowed_hosts` (`allowedHosts` in Java and PHP, `AllowedHosts` in C# and Go). For the shop, that list holds the help center's host.

He should set `networking` (`Networking` in C# and Go) in every environment create request, since a request that omits it might get `unrestricted`. With a self-hosted sandbox, equivalent traffic limits belong in his own firewall instead.